**If `stop_reason` isn't `tool_use`, Claude has delivered its answer. Why would I need more branches than that?**

Other stop reasons exist, and a simple Claude API tool loop lumps them together. This Python SDK check exits the same way for every value other than `tool_use`, including `max_tokens`:

```python
if response.stop_reason != "tool_use":
    break
```

That is enough for learning how thinking and tools interact, but two additions belong in place before production. Handle the other stop reasons, such as `max_tokens`, explicitly instead of treating every exit as a finished answer. Also limit how many requests one turn can make, because a `while True` loop keeps sending requests for as long as responses end in `tool_use`.